**Q: I assumed that adding a server through the MCP Inspector CLI would handle my API key differently from adding it in the web UI. Is there a separate path for secrets?**

There isn't. The CLI's catalog-writing methods, `servers/add`, `servers/edit`, and `servers/remove`, run through the very code that backs the server list in the Inspector web client. An `env` value or a client secret you supply on the command line ends up in the Inspector's secret store exactly as it would if you had entered it in the UI.

```bash
mcp-inspector --cli node build/index.js -e API_KEY=secret --method servers/add --server my-server
```

One exception applies: when the secret store is in-memory, a write that supplies `-e` values is refused, as is a `--rename`, because those secrets would vanish when the run exits.